A developer building a Zoom integration needs to know how OAuth tokens come into existence, when they expire, how they are refreshed and how they are revoked. Zoom OAuth involves three kinds of token: access tokens, refresh tokens and authorization codes. All three are described in the "Token Lifecycle" reference, which belongs to the oauth skill of the Zoom plugin, a partner-built Claude plugin published in Anthropic's knowledge-work-plugins repository on GitHub.